An IT administrator at a physician group is writing an internal wiki page on the tools his staff use. He wants the exact web addresses of the remote services that Anthropic's healthcare package connects to.

The Claude for Healthcare plugin (GitHub repository anthropics/healthcare) references five hosted MCP servers from its `.mcp.json`. Their URLs are:

| Server | URL |
|---|---|
| CMS Coverage | https://hcls.mcp.claude.com/cms_coverage/mcp |
| ICD10 Codes | https://hcls.mcp.claude.com/icd10_codes/mcp |
| NPI Registry | https://hcls.mcp.claude.com/npi_registry/mcp |
| Clinical Trials | https://hcls.mcp.claude.com/clinical_trials/mcp |
| PubMed | https://pubmed.mcp.claude.com/mcp |

Four of them share the host `hcls.mcp.claude.com` and differ in the path, where multi-word names are joined with underscores. PubMed is the exception, with its own host, `pubmed.mcp.claude.com`. Every address ends in `/mcp`.